**Q: My switch statement covers `end_turn`, `max_tokens` and `stop_sequence`. That's every stop reason in Claude's beta Messages API, yes?**

No, those are three of ten. `BetaStopReason` has ten values, and `"end_turn"`, `"max_tokens"` and `"stop_sequence"` are among them, which leaves seven that your switch does not handle. The API also has a separate type for stop details, `BetaStopDetails`, and it is a union of ten types as well. Its members include `BetaRefusalStopDetails`, `BetaPauseStopDetails` and `BetaMaxTokensStopDetails`, plus seven more. Add cases or a default branch for the other `BetaStopReason` values, and expect more than those three shapes when you read `BetaStopDetails`.